An undefined `stream` variable in Zoom Video SDK for Web code is what results from asking for the media stream before joining. The stream becomes available only once the join has completed, so the join must be awaited first and the stream fetched second. Per the singleton hierarchy guide in the Zoom plugin, the working order puts `await client.join(...)` ahead of `client.getMediaStream()`.

```javascript
await client.join(...);
const stream = client.getMediaStream();  // Works!
```